An attestation in claude.ai Security posture is a person's recorded statement of how the organization stands on a control, meaning one recommended setting or practice. It does not come from a check. Attestations are not limited to controls that need human judgment: most controls can carry one, and that includes automatic controls, whose results otherwise come from an automatic check. What the check found does not restrict whether an attestation can be attached.